Saypage, a plugin offered in the Claude marketplace, covers both Instagram account management and content writing, according to its listing. On the management side, users can handle their Instagram comments, posts and insights from the conversation. On the writing side, the listing says the plugin writes Reels, captions, carousels and weekly content calendars.